On a sports site, a Go service streams match recaps from Claude. The developer logs each incoming event and sees structures of different shapes, but wants only the words to appear as they arrive.

In the Anthropic Go SDK, reaching streamed text takes two nested type switches. The outer one looks at the event and selects `anthropic.ContentBlockDeltaEvent`, which carries an incremental piece (a delta) of a content block. The inner one looks at that event's `Delta` and selects `anthropic.TextDelta`, whose `Text` field has the new fragment. Here `stream` is the value returned by `client.Messages.NewStreaming`:

```go
for stream.Next() {
	event := stream.Current()
	switch eventVariant := event.AsAny().(type) {
	case anthropic.ContentBlockDeltaEvent:
		switch deltaVariant := eventVariant.Delta.AsAny().(type) {
		case anthropic.TextDelta:
			print(deltaVariant.Text)
		}
	}
}
```

Both levels call `.AsAny()` to obtain the concrete type. Events and deltas of other kinds match no case, so nothing is printed for them.